When Anthropic has verified the identity of a plugin's developer, the Claude marketplace can show that plugin with the developer tier "Verified". One listing with this tier belongs to Jotform Inc., whose plugin for creating, editing and sharing Jotform surveys goes by the name Survey Builder.